A `null` value in `content` after updating a Managed Agents memory on Amazon Bedrock is expected and does not mean the text was erased. Updates default to `view=basic`, a response mode that leaves the text out. Adding `view=full` to the URL brings it back:

```
POST /anthropic/v1/memory_stores/{memory_store_id}/memories/{memory_id}?view=full
```

In either mode, the beta Update a Memory endpoint responds with a `BetaManagedAgentsMemory` object, which describes one text document stored at a path in a memory store.